Usefulness to two audiences, the people who write MCP servers and the people who write MCP clients, is part of how new static annotations for Model Context Protocol tools come up for discussion. Beyond the four existing hints (`readOnlyHint`, `destructiveHint`, `idempotentHint`, `openWorldHint`), it is unsettled whether more deserve standardization and which would benefit both sides. This appears among the open questions in the charter of the Tool Annotations Interest Group, whose output is recommendations and not binding specification changes.